Claude Code can have a classifier review its actions instead of showing you a permission prompt. That review works action by action and does not form an isolation boundary around the session. Adding a boundary such as a container or VM therefore gives unattended runs an extra layer of defense, though it isn't required as it is with `--dangerously-skip-permissions`. The permission mode that uses this classifier is auto mode.